**Q: I've heard Anthropic claims that learning to use AI helps with learning unrelated subjects too. Is that what it says?**

Yes, that is one of the learning design principles behind Claude Academy. In its August 20, 2026 post, Anthropic said that learning to use AI effectively helps individuals and organizations alike upskill on virtually any topic, beyond making it easier to become fluent in AI itself. Its examples are practical: someone struggling with a dense explanation can ask Claude to draw a diagram of it, and a Socratic discussion or an interactive explainer is, in Anthropic's words, "simply a prompt away."